Accepted risks, controls nobody can attest to, and unreadable controls are easy to miss in a tally of Security posture results from the Compliance API. A risk that was accepted and is in effect has `status` `failed_check_accepted_risk` or `attested_accepted_risk`, and it is rated `passed`. A control that nobody can attest to has `status` `attestation_not_enabled`; the Security posture page labels it Descriptive, but its rating is `not_attested`. A control that could not be read has `status` `not_evaluated` and sits among the entries whose `rating` is `descriptive`.